**Q: Medidata plugin for Claude, site ranking: a site's track record counts toward its rank, correct?**

Correct. Past performance is one of the factors that Predictive Site Ranking, a tool in Medidata's MCP, uses to order clinical trial sites. Medidata's listing in the Claude marketplace describes the tool as "ranking sites based on indication, past performance, and various study criteria." Track record is therefore considered alongside the indication, meaning the condition the trial addresses, and various criteria of the study. The ranking serves Intelligent Trials customers who want to predict, during protocol planning, which sites align with their enrollment goals.